Working out which Compliance API error arrived follows an order. Start from the two values that belong to the API contract: the HTTP status code and the `type` inside the `error` object. Most errors are settled by that pair. A few responses share both values and need a further check, and the message serves only as the fallback there. The field to look at first, whenever the response includes it, is `error.details.error_code`.